**Q: New to Claude Platform here. I saw a setting called "Anthropic Human Review" and guessed it's something you opt into. What is it?**

For new workspaces that use Anthropic-managed storage, it starts out on, so there's nothing to opt into.

Two stages are involved. Anthropic's automated safety monitoring first checks your prompts and responses for misuse, with no person involved. A small, specialized team of approved reviewers at Anthropic can then review what the monitoring finds, and that second stage is what the name Anthropic Human Review refers to.

On Claude Platform, eligible enterprise organizations can turn it off on Anthropic-managed storage with Enterprise Data Controls, which is in beta.